# Decision guide: how MCP tools should answer in a plugin eval

A Claude Code plugin that connects to MCP servers can be evaluated with `claude plugin eval` (v2.1.269 or later) against mock files or against the real servers. A mock is a Markdown file for one tool, and its body is the tool's reply.

| Need | Choice |
| :- | :- |
| The reply repeats part of the request | Put `{{input.<field>}}` in the body |
| The reply depends on stored data | Use `{{file:fixtures/{input.<field>}.json}}`, which inserts a fixture file kept beside the mock |
| The plugin must handle a failing tool | Set `error: true`, which delivers the body as a tool error |
| The reply is easier to describe than to template | Set `type: agent` and write instructions in the body |
| Some servers real, mocked tools kept | Pass `--allow-real-servers` |
| Every server real | Pass `--mocks off` |

**Agent mocks.** With `type: agent`, the judge model set by `--judge-model` produces the answer, so replies vary from run to run and shift when the judge changes. These calls share a per-run budget of four times `max_turns`, and exceeding it aborts the run with score 0. After a run that finishes with no error or abort, the answers are saved in `mock-recordings/` under the results directory. `ADOPT.txt` there names each recording and the `.replay/<server>/` directory, beside its mock, where it can be copied.

**Real servers.** `--allow-real-servers` launches the real process for each server you haven't mocked, while mocked tools continue to answer from their files. `--mocks off` disregards `mocks/` completely and launches every server the plugin declares. Under both flags the processes run as you, outside the run's sandbox, and their tools require an `--allow-tools` grant.